**The CLI's move from bundled JavaScript to a native binary**

Ana builds container images for her team's CI jobs. Her recipe trims downloads by skipping optional packages, and she wants to know whether that habit is safe for Claude Code after reading that its packaging changed.

It deserves a second look. Claude Code 2.1.113, released April 17, 2026, changed the CLI (the `claude` command-line program) to spawn a native Claude Code binary instead of bundled JavaScript. That binary was delivered through a per-platform optional dependency, meaning a package specific to the platform being installed on.

Since the program that the CLI launches arrives by that route, Ana keeps optional dependencies enabled for Claude Code and installs it for the platform the container runs on. She then checks the result inside the image:

```bash
claude --version
```